# Troubleshooting: a Managed Agents session is scattered across traces or has no turn spans

These entries apply to Claude Managed Agents traced with OpenTelemetry through the Claude Python SDK. Tracing is in beta, and span names and attributes can change between versions.

**Symptom: each request appears as its own trace.** The SDK emits one CLIENT span per Sessions API request (`anthropic.sessions.create`, `anthropic.sessions.events.stream`, `anthropic.sessions.events.send`). A call made with no parent span lands in a separate trace. Open one span of your own around the whole session, as a web handler or queue consumer would, and tag it once the session exists:

```python
with tracer.start_as_current_span("handle_ticket") as span:
    session = client.beta.sessions.create(
        agent=agent.id, environment_id=environment.id, betas=BETAS
    )
    span.set_attribute("anthropic.session.id", session.id)
    # stream events, run tools and send results inside this block
```

**Symptom: the agent and environment creation calls are missing from the session's trace.** When they run before the wrapper span, they sit in traces of their own. Find them by ID: `anthropic.agents.create` records `gen_ai.agent.id`, and `anthropic.environments.create` records `anthropic.environment.id`.

**Symptom: your exporter shows no turn, model-request or bash spans.** The agent loop runs on Anthropic's infrastructure, with tools executing in the environment's container, so those steps are API spans and never pass through your process. They exist on the Claude API only, and they go to a destination, meaning your backend's OTLP HTTPS endpoint and auth header registered in the Console. After that is in place, the `traceparent` header on each SDK request attaches the API's turn spans to your trace.